Nadia works on a client that drives sessions through Remote Control. Its command menu lists every slash command, including those meant for a terminal, and she hides those with a hard-coded list that she has to keep updating by hand.

The session can tell her client which commands those are. Version 0.3.229 of the Claude Agent SDK for TypeScript added `terminal_slash_commands` to the system init message, the message that describes a session at its start. The field was added so that Remote Control clients can hide terminal-oriented commands.

Nadia reads `terminal_slash_commands` when the init message arrives and leaves those commands out when she builds the menu. Once her sessions run on 0.3.229 or later, the hard-coded list can be deleted.